Halfway through a long session, a lab-automation agent on Claude Fable 5.1 learns that a technician has plugged in a new instrument, and the agent needs a tool to control it. The team's workaround is restarting the conversation, which throws away the experiment planning done so far.

Editing the tool list wouldn't help: the Claude API's preserved-thinking prefix check verifies that everything before a replayed `thinking` block is unchanged, and adding a plain tool invalidates earlier blocks with `tool_set_changed`.

The `inline-tools-2026-09-15` beta offers an append-only route. The harness appends a `tool_addition` that carries the new tool's definition, leaving the existing tool list and history untouched, so the earlier thinking survives. This form exists only under that beta. Without it, the approach is to freeze each tool's text for the conversation and add or withdraw tools by reference.